Enterprise Frontier Safeguards (EFS) with zero data retention (ZDR) became something that companies building products on Claude could offer to their own eligible customers on December 17, 2026, when Anthropic announced its availability in public beta. Through those products, the customers can use Anthropic's most capable models, like Claude Fable 5.2, with ZDR in place. The offering also includes automated safety monitoring, which is meant to help detect sophisticated misuse.